A final result is still needed in async tools on the Claude Messages API when a running result, a `tool_result` with `status: "running"`, already carried the call's last output. The final result closes the call, and its `content` should be short:

```json
{
  "type": "tool_result",
  "tool_use_id": "toolu_01",
  "content": "Job 12 has finished."
}
```

No `status` is required on a final result. After it, the application sends nothing more for that call.